When AI guides people in a physical environment such as a kitchen, trust and clarity are critical, according to a founder quoted in an Anthropic case study. She contrasted two styles, the robotic checklist and the verbose explainer, with the feel of Claude's responses, which she likened to "a calm, competent sous-chef next to you." The speaker was Nicole Maffeo of Gambit Robotics, a company for which tone was one deciding factor in choosing Claude.